`billing_emails_updated` is the activity that the Claude API's compliance feed (GET `/v1/compliance/activities`) records when the organization's billing email recipients are updated. Three optional fields describe the recipients. `to_email_count` is the number of "to" recipients, `cc_email_count` is the number of "cc" recipients, and the boolean `primary_email_set` says whether a primary billing email is configured. Each of the three can also be null.